Every Anthropic SDK has exactly the same files, down to the byte, as test cases for its streaming accumulator, the code that builds a full message out of `message_*` and `content_block_*` events. This claim comes from the Anthropic SDK for PHP, whose `fixtures/README.md` in the GitHub repository anthropics/anthropic-sdk-php documents the files under the name shared accumulator snapshot fixtures.